**~/.claude/projects/ and workflow scripts**

`~/.claude/projects/` holds the session directories where the Claude Code runtime saves dynamic workflow scripts. When Claude launches a workflow (Claude Code v2.1.154 or later), the runtime writes the JavaScript orchestration script to a file under the current session's directory there. The file's path is included in the result of the `Workflow` tool call, so a Python Agent SDK program can capture it during the run and read the script afterward.

```python
path = info.get("script_path")  # captured from the Workflow tool result
if path and Path(path).exists():
    print(Path(path).read_text())
```